Signing in, sending API requests from a session that's already open, and running the `claude gateway` server are all refused by Claude Code in one specific state. That state is an organization's deployed managed settings source that exists but couldn't be read (an I/O error, say, and not a read the operating system denied), with no other admin source providing a policy. The refusal uses a modified form of the startup error's first line, `Unable to read managed policy settings.`, in which the managed setting `allowedProviders` is named.